A recruiter named Tomás wants Claude to work from what was actually said in his calls with hiring managers, word for word, going back many months. Before relying on it, he wants to know which meeting material Claude would receive and whether his subscription covers it.

The Granola plugin in the Claude Marketplace answers the first part. Granola is an AI notepad for meetings, and its plugin gives Claude three kinds of meeting context: notes, AI summaries and full transcripts.

The second part depends on his plan. The listing states: "Transcripts and full meeting history need a Business or Enterprise plan." Tomás wants both verbatim records and older meetings, so he needs one of those two Granola plans. He checks his plan first, then adds the plugin from claude.com/marketplace/plugins/granola with "Add to Claude."